**Q: I pay for Claude and installed the Small Business plugin, so every feature should work. Why did a skill say it couldn't generate my designs?**

Your Claude plan is only part of the picture. The Small Business plugin itself requires Pro, Max, Ultra, Team or Enterprise, but some features also depend on the plan you hold in the connected tool. Generating designs and staging sends are two that may need a higher tier in that tool. When a feature isn't available, the skill tells you so and offers a workaround. Check your tier in the tool that the skill was trying to use, or take the workaround it suggested.